Manufactured concerns and exhaustive lists are two things an eval audit report leaves out. A manufactured concern is a problem raised only to have something to say; it is unnecessary because an audit that finds nothing wrong is a valid result. An exhaustive list records every deviation from an ideal eval, which buries the handful of findings that matter. For an eval comparing Claude models or prompts, the report covers what bears on the decision being made.